**Restricting user deletion by both role and token scope**

Limiting user deletion to admins who also hold a token with `user:write:admin` takes two checks ahead of the handler for `DELETE /api/users/:id`. The first tests the role assigned by the application, and the second tests the scopes of the Zoom access token:

```javascript
app.delete('/api/users/:id',
  requireRole(['admin']),
  requireScopes(['user:write:admin']),
```

A request that clears both goes on to `deleteUser(req.params.id)`. This pairing of the `requireRole` and `requireScopes` Express middlewares is a usage example for a developer's own backend, shown in the Zoom plugin's authorization-patterns reference.